**`status: "running"` marks two kinds of result**

With async tools on the Claude Messages API, `status: "running"` on a `tool_result` block says that the call hasn't ended. The value appears on a call's first running result, which the application sends right away, and equally on any later progress update, which carries new output. The field therefore can't show which kind a block is. In the reference Python async tool loop, `add_results` adds results to `messages`, and once you add progress updates it needs another means of telling the two apart.